CMEK, or customer-managed encryption keys, has a specific job in a Claude Platform workspace that uses Enterprise Frontier Safeguards (EFS, in beta). EFS writes the workspace's Sealed Safety Data to a bucket that you own. With your key attached, Anthropic first encrypts that Sealed Safety Data under the key and only then writes it to the bucket, so encryption comes before the write.